Real money went into one eval run, during a measured Claude migration on a frontier-hard eval, only to show that the mid model tier at high effort cost more than the passing configuration already in hand. A search for the lowest cost at acceptable quality gains nothing from a more expensive candidate. Projecting the cost first and leaving that configuration unrun avoids the expense, and the model × effort cost walk calls this pruning by incumbent cost. Pruned configurations are deferred and can be re-admitted if projections recalibrate.